**Protecting Windows credentials from network path clicks**

Opening a path on a network share can hand your Windows credentials to whichever host the path points at. For that reason, Claude Code's fullscreen rendering (a research preview mode of the CLI that makes file paths clickable) gives no link to a UNC path, the network form written like `\\server\share\file.ts`. Such a path is displayed as ordinary text.